**`source .venv/bin/activate` and `deactivate`**

`source .venv/bin/activate` activates the Python virtual environment of the Excel demo agent in anthropics/claude-agent-sdk-demos. It is run from the agent folder, `excel-demo/agent`, and it must come first, before the environment is used:

```bash
# From the agent folder
source .venv/bin/activate
```

The companion command, `deactivate`, turns the environment off again and takes no arguments here:

```bash
deactivate
```